An endpoint administrator copies her company's Claude Code plugins to `/opt/acme/claude-plugins` on every workstation. She wants one file that makes the collection known, turns on the `acme-guard` plugin, and runs it ahead of whatever developers install, without losing Claude Code's own guard.

Three keys in `managed-settings.json` do the job together:

```json
{
  "extraKnownMarketplaces": {
    "acme-tools": {
      "source": { "source": "directory", "path": "/opt/acme/claude-plugins" }
    }
  },
  "enabledPlugins": { "acme-guard@acme-tools": true },
  "prependPlugins": ["acme-guard@acme-tools", "sec-default@builtin"]
}
```

`extraKnownMarketplaces` registers a plugin marketplace named `acme-tools` from the local directory. `enabledPlugins` enables `acme-guard` from that marketplace. `prependPlugins` runs the plugin's mods before every mod a user installs, in the listed order. The `sec-default@builtin` entry keeps the built-in guard, and it must be named whenever `prependPlugins` is set in managed settings. Claude Code skips a listed id whose plugin doesn't count as the organization's.